A broadcast engineer at a conference production firm is writing an integration for Zoom webinars that are streamed live. It must read the stream's details, change them and fetch the credential for joining. He plans to use the same permission suffix for all three calls.

The Zoom plugin in Anthropic's knowledge-work-plugins repository shows where that plan holds. Its reference to granular scopes, the OAuth permission strings listed per Zoom endpoint, gives `webinar:read:livestream` for "Get live stream details" and `webinar:update:livestream` for "Update a live stream". Each is also listed with `:admin` and `:master` variants.

The third call has fewer options. According to the reference, "Get a webinar's join token for live streaming" uses `webinar:read:live_streaming_token` or `webinar:read:live_streaming_token:admin`, with no `:master` variant listed. The base and `:admin` forms appear for all three endpoints.